When code execution is off for an organization, network egress for it reads as `false` in `code_execution_network_egress_enabled`, whatever was last stored. With directory sync disabled, a SCIM (System for Cross-domain Identity Management) mode that was configured does not appear in `sso_provisioning_mode`. For `ip_allowlist_enabled` to be `true`, two conditions must hold together: the allowlist is on, and it has one or more active ranges. These values come from Get effective organization settings in Anthropic's Compliance API, whose rows describe enforcement.